An engineering manager at a game studio is working within a single Claude Console Workspace for a dialogue prototype, and he wants a contractor to work there with him. A colleague tells him to use the Members page, and he wonders whether that is the right level.

Two levels need to be kept apart. Inviting people from the Members page at platform.claude.com/settings/members applies to the overall Claude Console organization, and only organization Admins can manage those members and invitations. Working within a specific Console Workspace follows separate instructions, found in the Claude Help Center article "Create and manage Workspaces in the Claude Console." If his goal is to bring the contractor into the organization as a whole, an Admin uses "+ Invite" on the Members page. For the task inside one Workspace, he should follow the Workspaces article.